A researcher has Claude Code run his Python script many times, each time with a variable set in front of the command. He works in the sandbox and would like these runs to go ahead without a permission question each time.

Claude Code 2.1.292 improved sandbox auto-allow, which lets commands run without a prompt, for this shape of command. An interpreter command with an environment variable prefix runs unprompted, as in:

```bash
FOO=bar python3 app.py
```

Here `FOO=bar` is the prefix and `python3` is the interpreter. The behavior has a condition: strict sandbox mode must be set in user settings, managed settings or settings passed with `--settings`. Those three locations are the ones the release names, so he sets strict sandbox mode in his user settings.